`WORK_DIR` takes one of two values in Anthropic's orchestration mode example (Claude API, Python SDK, `claude-opus-5-6`), and the unsandboxed bash tool runs its commands there. Normally it is `os.getcwd()`, so a developer targets a project by starting the script inside that project's directory. When the `DOC_TEST_MODE` environment variable is set for the automated test harness, it becomes a temporary directory that holds a small `sample.py` fixture and is removed at exit. With the fixture-writing lines left out, the logic is:

```python
if DOC_TEST_MODE:
    WORK_DIR = tempfile.mkdtemp(prefix="orchestration-")
    atexit.register(shutil.rmtree, WORK_DIR, ignore_errors=True)
else:
    WORK_DIR = os.getcwd()
```